**Do I need to pass a beta flag myself when I create a Claude Managed Agents session through the Python SDK?**

No. Managed Agents endpoints do require `anthropic-beta: managed-agents-2026-04-01`, on top of the `anthropic-version` header and the API key, but the SDK attaches it for you. That covers every call on these `client.beta` resources: `agents`, `environments`, `sessions`, `vaults`, `deployments` and `deployment_runs`. A call to `client.beta.sessions.create` therefore goes out with the header already set.

You write the header yourself only when you build the HTTP request without the SDK. One exception matters in that case: memory store endpoints (`client.beta.memory_stores.*`) take `agent-memory-2026-07-22` instead, and a memory store request that carries both values returns a 400.